A product manager at a personal finance app wants to explain confusing tax topics to ordinary filers. Before proposing an AI feature, he looks for evidence that customers at another company liked such explanations better than what came before.

Intuit TurboTax offers a reported example. It built an AI financial assistant powered by Claude that generates tax explanations for millions of customers. Anthropic's article "Building AI agents for financial services", published October 30, 2025, describes those explanations as clear and accurate, and says the AI-powered experiences achieved higher customer ratings than the non-Claude experiences of the previous tax season. In his proposal he should state the comparison as Anthropic gave it: customer ratings for the Claude-powered experiences set against those from the tax season before.